The Advancement Process is part of the Model Context Protocol (MCP) Contributor Ladder, the canonical definition of each role in the project. For each role, the Advancement Process defines four things: the nomination process, the sponsorship requirements, the review timeline and the inactivity criteria. MCP relies on it for the details of nominating, confirming and removing maintainers.